**A Claude Code update that did not go through**

When Claude Code has not updated, the message shown indicates what went wrong. If it ends with `The update was not installed.` and begins `Release verification failed for Claude Code <version> (<reason>).`, the release did not pass verification, and the parentheses hold the reason. If it reads `Auto-update failed · Run claude doctor`, the automatic update failed, and the command that the message tells the user to run is `claude doctor`.